A chief risk officer at a logistics firm has been told that software able to act on its own will soon handle tasks across the company. She wants something written for people in her role that lays out how to deploy it safely, what threats to expect, and how to defend against attackers who use AI.

Anthropic published a guide aimed at that reader on May 27, 2026. "Zero Trust for AI agents" is written for security and risk leaders and is associated with Anthropic's Claude Security product. It offers a practical security framework for deploying autonomous AI agents in the enterprise. Three subjects organize it: the new threat landscape, a tiered Zero Trust architecture (Zero Trust meaning trust nothing, verify everything, and assume breach has already occurred), and defensive operations built for AI-accelerated attacks.